# Claude Tag Bundles: Concepts

A Claude Tag Bundle is a named set of access that Claude can work with in Slack. It can hold connectors, repositories, plugins, credentials, and domains, and it can carry optional instructions for Claude. Once a Bundle is attached to a Slack channel or workspace, Claude can work with a team's tools in that place.

Each attachment is called a Bundle target, and the kind of place chosen determines the reach. Consider a Bundle named Support tools. Attached to the support channel, it is available to Claude in that channel. Attached to the workspace, it is available to Claude throughout the workspace, in public and private channels alike.

The life of a Bundle is divided between claude.ai and the Claude Tag API. Organization owners and Claude Tag admins can create a Bundle in claude.ai, and claude.ai is the only place where they can delete one. The API handles attaching and detaching, and it can change parts of an existing Bundle, including these:

- The instructions for Claude
- GitHub repositories
- The plugins that the Bundle loads
- Credentials for outside services
- Allowed and blocked domains

Detaching and deleting are therefore different operations. A script can detach Support tools from a channel through the API, but removing the Bundle itself takes an owner or admin working in claude.ai.

The Claude Tag API is in beta, under the beta header `experimental-claude-tag-2026-10-21`. Only Claude Enterprise organizations can use it.